**A bulk import that stops short of 500**

An education platform imports a long list of publisher sites that Claude should be able to reach. The script adds one rule per site, and after 460 successful additions the next request returns `400` with `domain_limit_exceeded`.

Each rule is a domain entry in a Claude Tag Bundle, added through the Claude Tag API (beta, Claude Enterprise organizations only) with `POST /domains` under `https://api.anthropic.com/v1/organizations/claude_tag/bundles/{bundle_id}`. Entries can be added until the Bundle holds 500, and that total includes any entries that people added. Here, admins had already created 40, so the script's 460 filled the Bundle.

Before importing, the developer should count existing entries with `GET /domains`, which returns a paginated list, and subtract the total from 500. Entries that are no longer needed can be removed with `DELETE /domains/{domain_id}`, unless their `read_only` field is `true`.